**Backlog MCP Server shows "Verified" in the Claude marketplace. That means Anthropic checked who the developer is, correct?**

Correct. "Verified" is the developer tier shown on the Claude marketplace listing for Backlog MCP Server, the plugin that connects Claude to Nulab's Backlog project management, issue tracking and Git/SVN platform. The marketplace explains the tier in these words: "Verified plugins come from developers whose identity Anthropic has verified." The label is therefore a statement about the developer's identity: Backlog MCP Server comes from a developer whose identity Anthropic has verified.